**Questions from a new MCP contributor**

*How are big changes to the Model Context Protocol (MCP) proposed?*
The primary mechanism is the Specification Enhancement Proposal (SEP). Each one states a concise technical specification and the rationale for the feature. Every SEP mentioned here is Final, meaning finalized with a complete reference implementation.

*Which SEP covers the proposal workflow?*
SEP-1850, "PR-Based SEP Workflow", created 2025-11-20. SEP-2484, created 2026-03-27, requires conformance tests for Standards Track SEPs to reach Final status.

*Where is project governance covered?*
Start with SEP-932, "Model Context Protocol Governance" (2025-07-08). SEP-2085 (2025-12-05) covers governance succession and amendment procedures.

*What about groups?*
SEP-1302 (2025-08-05) formalizes working groups and interest groups, and its type is Standards Track even though its subject is governance. SEP-2149 (2025-01-15) covers group governance and a charter template.

*Are there proposals on contributors and communication?*
SEP-2148 (2026-01-15) is the MCP contributor ladder, and SEP-994 (2025-07-17) covers shared communication practices.

*Which Process SEPs address lifecycles?*
Two do. SEP-2596, "Specification Feature Lifecycle and Deprecation Policy", was created 2026-04-17, and SEP-3392, "Extension Lifecycle", was created 2026-09-25. Related Standards Track proposals are SEP-2577, "Deprecate Roots, Sampling, and Logging" (2026-04-14), and SEP-2133, "Extensions" (2025-01-21).